# Timeline: from finished draft to next step in outreach-composer

Once the drafts are written and checked, the outreach-composer skill in Anthropic's small-business plugin directs Claude through these stages in order.

1. **Show.** Before anything queues, the owner sees the full sequence, meaning the first message and its follow-ups, laid out by `reference/output_template.md`. The first message is complete, while the rest are reduced to subject lines and angles, because owners read the first closely and skim the others.

2. **Revise.** Claude asks what to change. The skill says to expect edits, as "the first pass is a proposal, not a delivery." Each edit is folded back into the voice profile, the shared record of how the owner writes, so that a correction made once need not be repeated.

3. **Approve.** Sending under the owner's name is the skill's highest-consequence action. Claude states the number of messages, the recipients, the schedule and the sending account, then waits for an explicit yes for that batch. A yes to message one does not cover the follow-ups, which are confirmed separately or left as drafts for the owner to release individually.

4. **Log.** With HubSpot connected, every touch is recorded: what went out, when, to whom, and its place in the sequence. Without a CRM, a file holds the record so the next run knows who was contacted and nobody gets the same opener twice.

5. **Offer what comes next.** The natural follow-on is `crm-autopilot` ("update the CRM"), which keeps the next-step queue current as replies come in. Also nearby are `speed-to-lead` ("leads are going cold") for catching responses fast and `lead-finder` ("find me customers") for when the list runs dry. Claude offers three at most and skips any that the owner already declined in the session.